`CanSendQuery()` on `IMeetingSendQueryHandler` is the check that precedes asking an AI Companion question in the Zoom Meeting SDK for Windows. A true result lets the app call `SendQueryQuestion()` with the question as a wide string. A false result means the app needs to request the privilege with `RequestSendQueryPrivilege()`. The Zoom plugin's example in anthropics/knowledge-work-plugins runs this branch inside `onQueryStateStarted`:

```cpp
if (pHandler->CanSendQuery()) {
    // Send a question
    pHandler->SendQueryQuestion(L"What were the main action items?");
} else {
    // Need to request privilege
    pHandler->RequestSendQueryPrivilege();
}
```